**Q: I'm new to pulling meeting data out of Zoom through Claude. What kinds of results should I expect when I search and retrieve?**

The `zoom-mcp` skill in the partner-built Zoom plugin, which guides Claude's use of Zoom's hosted MCP (Model Context Protocol) server, says two result families matter most.

- **Recap-oriented results** cover the AI summary, meeting-linked documents, recordings and related assets.
- **Recording-oriented results** cover cloud recording references and transcript-capable resources.

Recordings appear in both families: as one of a meeting's items in the first, and as cloud recording references in the second. For the main retrieval workflow, the skill points to its example file `examples/transcript-retrieval.md`.